**Q: I've seen the line asking CAISey to name the household it's answering about. Surely Claude uses that identical line when the subject is an account?**

A: Not for the opening question. In Anthropic's Claude for Financial Advisors plugin, `ask-caisey.md` has Claude close an opening question to CAISey, CAIS's assistant, with an identity request, a sentence asking CAISey to say whom it is answering about. When the subject is an account rather than a household, the request reads:

> Please name the household and the account you are answering about, and if more than one account matches, list them instead of answering.

This version asks for both the household and the account, and for a list of accounts when several match.